**Chromatin accessibility and perturbation analysis in the scVI-Tools skill bundle**

The scVI-Tools skill bundle for Claude, a single skill for deep learning-based single-cell analysis, includes chromatin accessibility analysis and perturbation analysis among its topics. PeakVI and scBasset are the two models it covers for chromatin accessibility. For perturbation analysis it covers one model, contrastiveVI. The skill supplies workflows, parameter tuning guidance and troubleshooting for each of them.